**Why the External Storage health flag is not a monitor**

A bucket can stop working while its health flag still reads `true`, since the flag reflects only the latest recorded check. For that reason the Anthropic Terraform provider's documentation warns against using it for monitoring. The time of that check is available as an RFC 3339 string in `last_checked_at`. The flag itself is `healthy`, and both attributes are exposed by the `active`, `available` and `draining` blocks under `status` in `anthropic_beta_external_storages`.